**Listing only an agent's tool activity in Claude Managed Agents**

Sometimes only part of a session's history matters, such as the tool calls an agent made and their results. Claude Managed Agents, a beta feature, can narrow an event listing to the kinds you name, so other event types stay out of the response. With the Python SDK, put the wanted type strings in a list and pass it as the `types` argument:

```python
tool_events = client.beta.sessions.events.list(
    session.id, types=["agent.tool_use", "agent.tool_result"]
)
```

Leaving that argument out retrieves the full event history.